Mateo is the only developer on a booking app for climbing gyms. He wants a mockup of a waitlist screen tonight, in the app's existing style, and he has never collected that style anywhere outside the code itself.

He can get it with no setup by asking for a Claude Design prototype from a Claude Code session inside the project's repository. Claude can read the code and pick up the colors, type and spacing the product already uses. Mateo asks as he would in any conversation: "Prototype a waitlist screen that follows the same layout as the settings page."

This is the alternative to setting up a design system, which keeps colors, type and components in one place in Claude and is the recommended option. In a large repository, it helps to tell Claude which package or folder holds the components.